**Q: Part of our fleet is on an older Claude Desktop on 3P build. Those users never see a prompt about files, and their size limits seem much lower. Did we misconfigure something?**

Check whether those devices run a version before Claude Desktop 19.56994.0. File exchange with managed `http` MCP servers needs 19.28495.1 or later, but before 19.56994.0, Claude asks no separate question about files. The limits there apply per call: the files of one call can total up to 100 MB to send and 25 MB to save.

In 19.56994.0 or later, Claude asks once before sending the first file to a server and once before saving the first offered download. Limits become 499 MB per sent file (less for Gmail, Google Drive, and Microsoft 365) and 500 MB per saved file.